**Does Anthropic's effort comparison grade the answers? I assumed it produced some kind of quality score per level.**

A quality score isn't what it's built around. "Comparing effort levels," one of the Claude Platform thinking examples, compares two measures: tokens and time. Its method is to take one prompt and send that same prompt at every effort level, then set the token and time figures side by side. Because the prompt stays fixed, the effort level is the thing that varies from run to run. If you also want to judge the answers themselves, treat that as an evaluation you add on top of those two measurements.